**Q: How does the grant-rfp-writer skill decide which postings I actually see?**

The grant-rfp-writer skill in Anthropic's Small Business plugin screens a daily opportunity feed before anything reaches the business owner, on the premise that almost none of the feed is for you. It runs six checks in order, cheapest first:

1. **Eligibility category:** entity type and set-aside status, which kills most of the list instantly.
2. **NAICS or program area:** whether this is the work the organization does.
3. **Geography:** place of performance or service area.
4. **Dollar size:** measured against realistic capacity, both floor and ceiling.
5. **Deadline feasibility:** whether the due date can be met.
6. **Incumbent presence:** whether someone already holds the work.